A warehouse company's chief operating officer sees that the inventory agent finishes its tasks every night. Asked by a colleague how she knows it is working for the company and not for an intruder, she realizes she only sees finished results.

Phase 8 of the agent implementation workflow in Anthropic's Zero Trust for AI Agents guide, titled "Measure what matters", takes up this gap. It argues that when agentic systems operate as black boxes, teams cannot tell whether they are delivering intended outcomes or have been compromised and are serving attacker objectives.

The guide's remedy is visibility in three parts: seeing what agents do, understanding why, and receiving that information quickly enough to act. It says these factors determine whether teams catch divergent behavior early or face catastrophic failure. The measures it covers are dwell time and coverage, explainability, behavior, and detection speed.